**Q: A sister team applied for Enterprise Frontier Safeguards a while back. Should my team send in its own application to be safe?**

Please don't. An Enterprise Frontier Safeguards (EFS, in beta) application is made one time for the entire company, and a company that has already applied should not apply again. The application should come from the organization where the company plans to use EFS or the data retention exemption, which lets an organization that already has Legacy zero data retention use supported Covered Models (models that require data retention) under it.

Government is handled differently: every government agency files separately. These rules hold for Verification Portal applications on Claude Platform, Claude Platform on AWS, and Claude Models on Google Cloud (Anthropic managed).